**New to this. When Block talks about "secure by default" for AI work, what's a concrete example?**

Bradley Axen, Block's Head of AI Capabilities, pointed to network access. In his October 2026 interview with Anthropic, he said a big part of Block's security story is building systems that are secure by default, and his example was using a network allow list instead of a deny list. An allow list permits only the destinations that have been approved, while a deny list blocks named destinations and lets everything else through. Axen said measures of this kind stop the worst kinds of problems.